# Design note: templates and instances in the Claude Agent SDK email-agent demo

The email-agent demo in anthropics/claude-agent-sdk-demos wants its Actions, the operations a user runs with one click in chat, to match that user's own vendors, customers, workflow and business processes. Actions Specification (v2) meets this goal by splitting an Action into two TypeScript types, an approach it calls a hybrid template + instantiation model.

**The template is the reusable part.** It defines a user-specific pattern and is paired with a handler function. An `ActionTemplate` must have an `id`, a `name`, a `description` and a `parameterSchema`, and it may have an `icon`. The `parameterSchema` is a JSON Schema of `type: "object"`. Every entry in its `properties` states a `type` and a `description` and may add `enum` or `default`, and an optional `required` array lists the mandatory parameters.

**The instance is the conversational part.** The chat agent creates an `ActionInstance` mid-conversation by giving a template precise parameters.

```typescript
export interface ActionInstance {
  instanceId: string;
  templateId: string;
  label: string;
  description?: string;
  params: Record<string, any>;
  style?: "primary" | "secondary" | "danger";
  sessionId: string;
  createdAt: string;
}
```

Here `templateId` points back to the template, `label` is the button text that the agent generates, and `params` is what the handler receives. The `sessionId` ties the instance to its chat session, and `createdAt` records when it was made. Only `description` and `style` can be omitted.

A consequence for authors is that a template's `name` and an instance's `label` are separate. The template carries a fixed name, while the agent writes a label such as "Send payment reminder to ACME Corp for Invoice #2024-001" for the case at hand.